**Zoom Docs API base URL**

The Zoom Docs API is served from the base URL `https://api.zoom.us/v2`, according to the Zoom Docs reference in the Zoom plugin from Anthropic's knowledge-work-plugins repository. Every endpoint path that the reference lists starts with `/docs/`, including `/docs/files`, `/docs/exports`, `/docs/imports` and `/docs/file_uploads`. Joining the base URL to a path gives the full request address, as in the operation that creates a file:

```
POST https://api.zoom.us/v2/docs/files
```